**I'm new to this and thinking about applying to host a Claude Corps fellow. A colleague said Anthropic has a webinar I can watch whenever I like. Is that true, and what's in it?**

Your colleague is right. "Claude Corps: How to Become a Host Organization" is an Anthropic webinar for nonprofits, and it is available on demand. It walks through what hosting a fellow looks like in Claude Corps, the fully funded 12-month fellowship that places AI-trained, early-career fellows inside mission-driven organizations. The session covers what Anthropic and CodePath will provide to hosts, what is asked of host organizations, and how to apply. It also includes an open Q&A for questions about hosting, projects and applications.